**The layered design of Zoom's Meeting SDK wrapper for Electron**

Anthropic's knowledge-work-plugins repository on GitHub includes a partner-built Zoom plugin, a Claude plugin for planning, building and debugging Zoom integrations. Among its references is a short architecture guide for the Zoom Meeting SDK on Electron, titled "SDK Architecture Pattern". The guide sums up the Electron wrapper in one line: it "follows a service + controller + event callback model." An application therefore deals with three kinds of things. It obtains services, it obtains controllers, and it receives the outcome of its actions through event callbacks, which are functions that it registers in advance.

The guide divides the wrapper into five core layers:

1. The `zoom_sdk` bootstrap/auth wrappers.
2. A meeting service facade.
3. Feature controllers.
4. The settings service and its controllers.
5. Optional modules.

The names of the layers echo the model. The second layer is a service, the third consists of controllers, and the settings layer contains both.

Feature controllers are divided by meeting capability. The guide names audio, video, participants, recording, share and chat, and it ends that list with "etc.", so the six are examples and do not form a complete inventory. A developer who works on chat looks to the feature controller layer, and so does one who works on recording or participants. Authentication belongs elsewhere, in the `zoom_sdk` bootstrap/auth wrappers, and settings have a layer of their own, listed separately from the feature controllers.